**I assumed that giving my MCP server a UI in Claude means setting up React and a bundler. Is there a lighter way to start?**

React isn't required. An MCP App, the interactive UI that an MCP server renders inside a Claude conversation, can be written in plain JavaScript. The Claude docs guide "Add an interactive UI to your MCP server" adds a one-tool MCP App to the quickstart MCP server from those docs, using plain JavaScript with no build step. If you do prefer a framework, the modelcontextprotocol/ext-apps repository on GitHub has example implementations in vanilla JS, React, Vue, Svelte, and more, in its `examples` folder.